**Q: We have a BAA with Anthropic. Some of our customers send patient records through our app. Does the BAA let that traffic go to an EFS workspace?**

No. Enterprise Frontier Safeguards (EFS) on Claude Platform is not a HIPAA-eligible service, and your Business Associate Agreement (BAA) doesn't cover it. Do not send protected health information (PHI) to any workspace that uses EFS. It makes no difference that the records come from your customers, because the rule includes PHI that you send on their behalf. If your customers' traffic includes PHI, plan how to split that traffic off before you accept the EFS terms.